**We already have CI dashboards. What is the Claude Cookbook's observability agent supposed to do beyond watching builds go red?**

Its aim is to take part in the response to a failure. The Observability Agent notebook (September 12, 2025) described its Python agent, connected to Model Context Protocol (MCP) servers, as an autonomous observability system with three abilities. It monitors GitHub Actions workflows, it tells real failures apart from security restrictions, and it delivers detailed analysis of test failures.

The notebook framed this as a shift in a DevOps workflow from passive monitoring to intelligent incident response. One of its prompts shows the flavor: it asked for CI health on facebook/react, with severity and prioritized actions summarized for an on-call engineer, while specifying a read-only analysis with no issues or PRs created.